**Q: What evidence backs a config-combination finding from the Claude Security plugin?**

A: The configuration interaction audit, stage 3 of the attack-surface-analysis skill in the Claude Security plugin for Claude Code, tells Claude never to assert a joint effect from option names, docs or configuration intent. Every finding records five things:

- The exact option names and values, with their source layer.
- The connecting code verbatim, with file:line.
- The trace from configuration load through normalization to the decision point that shows the effect.
- Proof from the loader's and validator's code that the configuration is accepted without error, warning or documented description.
- The minimal change from the default configuration that realizes the effect.